A continuous improvement analyst has asked for last month's production to be merged with order data, and he wants to know what he will be holding when the run ends.

The data-consolidate skill in Claude for Manufacturing, Anthropic's plugin for plant work, emits two outputs. The first is an XLSX dataset, the working dataset joined from the plant's scheduled exports and connector data. The plugin's data-dependent skills read from this dataset by default. The second is an HTML data quality report.

Both come at the last step of the run. Before emitting them, the skill reports each source's timestamp and coverage window, normalizes keys, joins the sources, classifies every mismatch and proposes each fix, applying nothing without a yes. The analyst therefore ends with two files, one a spreadsheet workbook and the other an HTML report.